A language school runs live online lessons on the Zoom Video SDK, and its developer, Marta, wants an automated participant on a Linux server to join each session and play a recorded listening exercise, so that teachers don't have to play it themselves.

The pattern that fits is virtual audio/video injection. The Zoom plugin, a partner-built Claude plugin in Anthropic's knowledge-work-plugins repository on GitHub, covers it in a Video SDK example for Linux titled "Virtual Audio/Video (Injection) (Linux)". Injection means that a bot participant puts generated or prerecorded media into the session.

The example names two cases for it: a bot that plays a pre-recorded clip into the session, and a bot that generates audio or video programmatically. Marta's listening exercise is the first case. If she later had the bot produce its audio or video in code, that would be the second case, and the same pattern would apply.